**Q: I heard Bolt's design system agent takes nearly an hour. So every prototype means an hour's wait?**

No, the long run is the generation of the design system, and that is done once up front. According to Anthropic's case study on StackBlitz's Bolt, this autonomous research phase lasts from 40 minutes to an hour and a half, depending on how many sources are connected, and averages around 53 minutes. During it, the agent reads the company's design sources and consolidates them.

After that, any team member can prompt Bolt for unlimited on-brand prototypes at roughly five minutes each. The case study says these need minimal engineer rework to ship.